**The `get_record` tool**

`get_record` is the only tool in Anthropic's inventory agent tutorial for the Claude API. It retrieves a product or supplier record by ID. Its `input_schema` describes an object with a single property, the required string `id`. In the Python SDK:

```python
get_record: ToolParam = {
    "name": "get_record",
    "description": "Get a product or supplier record by ID.",
    "input_schema": {
        "type": "object",
        "properties": {"id": {"type": "string"}},
        "required": ["id"],
    },
}
```

When Claude calls the tool, the code reads the requested value from the `tool_use` block as `block.input["id"]`.